Connectors, in the plugins of Anthropic's anthropics/knowledge-work-plugins repository, wire Claude to the external tools that a role depends on. CRMs, project trackers, data warehouses and design tools are among the kinds named. The link is made via MCP servers, and each plugin keeps its tool connections in a file called `.mcp.json`.